**Q: My Claude Enterprise MCP tunnel on Helm now connects through our forward proxy. I added the proxy under `mcpServers` in the egress policy, so I'm finished, right?**

Not yet. When a tunnel stack is already running and you added the HTTP forward proxy under `networkPolicy.egress.mcpServers` in the Helm chart, that entry is only a temporary one. The pods still keep their direct route to Anthropic, and a second change to the egress policy is what takes that route away. In it, you point `networkPolicy.egress.anthropic` at the forward proxy's IP ranges and port, drop the forward proxy from `mcpServers`, and apply the result. Hold off until the tunnel client's `doctor` check shows that every pod goes through the forward proxy.